**Where do I hook Claude Cowork up to the systems our finance team uses? I've been clicking around and can't find it, and I'd like to know who decides what it can reach.**

Go to Customize → Connectors in Claude Cowork and set them up there. A connector lets Cowork work directly with one of your team's systems, and Cowork is more powerful when it has that direct access. For finance tasks such as variance commentary, relevant connectors include NetSuite, Google Drive and Microsoft 365. As for who decides, you do: the user controls permissions and access for the tools connected to Cowork.